The SDK's tool runner takes over three parts of tool use on the Claude API: the agentic loop, error wrapping, and type safety. The agentic loop is the repeated cycle in which Claude requests tools, the tools run, and their results are sent back. The tool runner is an abstraction that handles these parts automatically, which suits developers who don't want to write that code themselves.